**I deleted the session: the report is gone but my upload is still there?**

Confused newbie here! My Claude Managed Agents session read a CSV that I uploaded and generated a report. After I deleted the session, the report vanished and the CSV stayed. Bug?

**Answer:** That is the intended behavior in Claude Managed Agents (beta). The two files follow different rules:

- **Files the session produces**, like your report, are deleted along with the session. Download any that you want to keep before you delete it.
- **Files you uploaded**, like your CSV, are not deleted with the session.

Memory stores and vaults behave like uploads: they outlast the session. To remove an uploaded file, a memory store, or a vault, delete it separately.